One Azure vault at a print shop holds a dozen unrelated keys, and the developer of its Claude-powered proofreading tool wants Anthropic's access tied to just one of them.

Customer-managed encryption keys (CMEK) for Claude are set up that way. Anthropic's application, `anthropic-cmek-client-us`, requests no Microsoft Graph permissions. The role it receives, **Key Vault Crypto Service Encryption User**, lets it read the key's metadata and use the key to wrap and unwrap other keys.

Where the role is assigned matters. In the Azure portal, open the vault, select **Keys**, and open the key itself. On that key's **Access control (IAM)** tab, click **Add > Add role assignment**, pick the role, select `anthropic-cmek-client-us` as the member, and finish with **Review + assign**. The vault's own IAM tab is the wrong place.